A fitness-coaching bot on Claude Sonnet 5.6 retries a failed call once with an option that discards stale reasoning. The retry works, but the very next user message fails again with the same 400 error. The developer had expected the retry to repair the conversation.

The option is `thinking.block_binding.prefix_mismatch_behavior` with the value `"drop_block"`, available on the Claude API under the beta header `thinking-binding-controls-2026-08-01`. It drops thinking blocks that fail the prefix check, which detects changes to `system`, `tools`, or earlier messages. The setting acts on the single request that carries it. The failing blocks aren't made valid by it: as long as the change is in place, they are invalid on every later request that sends them. The bot's next request resent those blocks with the setting absent, and Claude Sonnet 5.6 returns a 400 error in that case. The fix is to send `"drop_block"` on that conversation's later requests too.